**Q: I've used the Drafts app on macOS for years and rely on its actions. I believe the Drafts MCP server in the Claude marketplace can both list them and run them. Correct?**

A: Yes. The Drafts MCP (Model Context Protocol) server has two tools for Drafts app actions: `drafts_list_actions`, which lists them, and `drafts_run_action`, which runs one. The first name ends in the plural "actions" and the second in the singular "action". Running actions programmatically is one of the capabilities that the marketplace listing names, next to managing drafts, workspaces and tags. As with the rest of the server, an AI assistant using these two tools interacts with the Drafts app on macOS through AppleScript.